Two hundred synthetic production traces come with the Tamberwick Home support-desk example in Anthropic's single-agent-loop-kit. They are generated rather than real, which fits a company that is itself made up. Each subagent call takes up its own line in the data. Inside `examples/support-desk`, the 200 traces are kept in the file `traces/traces.jsonl`.